A cloud engineer at a game studio, Noah, is porting a script that retires Claude Managed Agents agents over to Claude Platform on AWS. The old script sends a bearer API key, while his shell holds an AWS access key, a secret key and a session token.

Those AWS credentials are what the example for the beta Archive Agent endpoint uses on Claude Platform on AWS. It authenticates with AWS SigV4 request signing instead of a bearer API key. In curl, `--aws-sigv4` names the region and `aws-external-anthropic`, `--user` carries the key pair, and the session token travels in `x-amz-security-token`:

```bash
curl https://aws-external-anthropic.$AWS_REGION.api.aws/v1/agents/$AGENT_ID/archive \
    -X POST \
    -H 'anthropic-version: 2026-10-21' \
    -H 'anthropic-beta: managed-agents-2026-04-01' \
    --aws-sigv4 "aws:amz:$AWS_REGION:aws-external-anthropic" \
    --user "$AWS_ACCESS_KEY_ID:$AWS_SECRET_ACCESS_KEY" \
    -H "x-amz-security-token: $AWS_SESSION_TOKEN" \
    -H "anthropic-workspace-id: $ANTHROPIC_AWS_WORKSPACE_ID"
```

Noah drops the bearer `Authorization` line from his script.